**Review comments on a proposal: "Move our triage job to a cheaper Claude model"**

The proposal swaps the model behind a Claude API issue-triage job for one with a lower token price. Three comments need answers before approval.

**Comment 1: prompt caching is still off.** Prompt caching caches the context that repeats across requests. Anthropic ranks it as the largest free win, meaning a lever that reduces spend and leaves quality untouched, and it was usually the largest lever of any kind in Anthropic's measurements. A 20-issue triage job on Claude Sonnet 5 cost $3.36 USD a run with caching off. In runs on August 19, 2026, that job cost $0.57 USD with caching on and no input trimming. Please enable caching before giving up any quality.

**Comment 2: effort was never tested.** The proposal says that output quality is fine and only the bill is a problem. For that situation, Anthropic suggests trying lower effort on the model already in use. The effort setting gives up some intelligence in return for lower latency and cost, and it does so inside one model, so no migration is involved.

**Comment 3: price was the only criterion.** Selecting a Claude model means weighing capability, speed, and cost across the whole family, and the proposal covers one of the three. Claude models are billed per token, and current rates for every model are on the Pricing page (platform.claude.com/docs/en/about-claude/pricing). Take the rates from there, including the cache-read rate, which differs by model. Then compare candidates on cost per completed task rather than per token.

If our triage output can be checked and the volume is high, Claude Haiku 5.5 is the first model to try.